An in-house lawyer at a logistics company wanted a single heading in his opposition brief to cover two points: that the claim was filed too late, and that the plaintiff had waived it anyway. He thought combining them would keep the brief tight.

The brief-section-drafter skill in Anthropic's claude-for-legal litigation-legal plugin, which has Claude draft sections of a brief in house style, handles this differently. Its rule for argument sections reads: "One argument per section. If it's really two arguments, it's two sections." Lateness and waiver are separate arguments, so under this rule Claude would draft them as two sections rather than folding both under one heading. Each section carries its own case citations with pincites, the page-specific references that the skill requires for every legal proposition.